A consultant has two clients who both want a strategy deck. One works entirely in PowerPoint, and the other shares everything through Google Slides. He would like Claude to build the presentations, but he needs to hand each client a file in the program that client uses. The Moda plugin for Claude, listed in the Claude marketplace as "Moda - Slides and Designs," creates presentations that export natively to PowerPoint or Google Slides. After connecting Moda and adding his brand, he asks Claude for each deck, then exports one to PowerPoint and the other to Google Slides. Moda's listing describes its designs as having fully editable text and layers, and the plugin's tool list includes one named `export`.